**Q: I figured test-command-arguments.sh would run my slash command with different inputs and report pass or fail. Is that what it does?**

It doesn't run the command. The `test-command-arguments.sh` example in the testing guide of the command-development skill (plugin-dev plugin, Anthropic's claude-plugins-official repository) takes a command name and only prints four test cases: no arguments, a single argument, multiple arguments and special characters. Each printed case shows the invocation and an expected result, and is marked "Manual test required". The second case looks like this:

```bash
echo "Test 2: Single argument"
echo "  Command: /$COMMAND test-value"
echo "  Expected: 'test-value' appears in output"
echo "  Manual test required"
```

You then type each invocation into Claude Code yourself and compare the result.